**`agent.custom_tool_use` as the home for hook logic**

`agent.custom_tool_use` is the Claude Managed Agents (beta) event that your client sees for every custom tool call before it responds with `user.custom_tool_result`. Logic from the Claude Agent SDK's `PreToolUse` and `PostToolUse` hooks goes in that handler. In this Python sketch, `client` is an `Anthropic()` client, `stream` is the session's event stream and `get_weather` is your own function:

```python
for event in stream:
    if event.type == "agent.custom_tool_use":
        # former PreToolUse logic
        result = get_weather(**event.input)
        # former PostToolUse logic
        client.beta.sessions.events.send(
            session.id,
            events=[
                {
                    "type": "user.custom_tool_result",
                    "custom_tool_use_id": event.id,
                    "content": [{"type": "text", "text": result}],
                }
            ],
        )
```